A trace turn's `attachments` list carries output artifacts in the claude-api skill's eval hill-climbing workflow. A trace is the verbatim conversation of one case and rep, stored in `traces/<id>_rep<k>.json` as a JSON list of turns. When the evaluated Claude app produces a file, the runner attaches it to the turn that produced it:

```json
{"role":"assistant","content":"...","attachments":[{"kind":"html","ref":"v2/out/case_3.html"}]}
```

The full report viewer renders the artifact below that turn. Input artifacts use a different slot, the case's row in `results.jsonl`.